**Sending `scope` on a refresh, and other request mistakes**

Adding a `scope` parameter while refreshing a billing connection (one approved with `billing:attribution`) is refused in the Claude Platform OAuth beta, and so is asking for a scope your app isn't allowed. Both mistakes return `invalid_scope`. A different group of mistakes at the pushed authorization request (PAR) and token endpoints concerns required parameters, such as forgetting `state`, dropping the PKCE challenge, or naming a `user_profile_id` with no active profile in your organization. Those come back as `invalid_request`.